On a beekeeping-log assistant built with Claude Managed Agents, hive notes have piled up with repeats, and the developer wants Claude to reread past conversations and tidy them. He copies the headers from a working session request into a new hand-written HTTP call, and the cleanup job is not accessible.

The feature he is calling is dreams, a research preview on the Claude API. A dream is an asynchronous job that reads a memory store and past session transcripts, then writes a new, reorganized store. His copied request carries only `managed-agents-2026-04-01`, the beta header that session calls use, and that header alone does not grant access to dreams. Dream endpoints require `dreaming-2026-04-21`, so he adds that value to the request's beta headers. Calls made through the Claude SDK get the right header set for them.